**The `user-profiles-billing-2026-10-01` beta header**

`user-profiles-billing-2026-10-01` is the beta header for Linked billing, which Anthropic launched in beta on Claude Platform on November 17, 2026. The feature made it possible for a developer's customers to cover the Claude usage generated in that developer's app through a Claude organization of their own. One condition applied to the customer: Linked billing works when the customer's organization pays Anthropic directly for API usage.